**Lesson list for the transports part of the advanced MCP course?**

*Claude Academy, advanced Model Context Protocol course. What's in the section on how messages get sent around? Titles, please.*

That section of "Model Context Protocol: Advanced Topics" is called "Transports and communication", and it contains five lessons. In order, they are:

1. "JSON message types"
2. "The STDIO transport"
3. "The StreamableHTTP transport"
4. "StreamableHTTP in depth"
5. "State and the StreamableHTTP transport"

So the section opens with message types and then turns to the two transports, STDIO and StreamableHTTP. It sits in the middle of the 11-lesson course, after "Core MCP features" and before "Assessment and next steps".